**A long analysis finished in the code execution sandbox, but the spreadsheet landed in the wrong folder. Must I run the whole job again?**

You can fetch it without a rerun. With Claude's code execution tool, only files at the top level of `$OUTPUT_DIR` are returned, but a file written to another path still exists inside the container. Reuse that container by passing its ID in the `container` parameter, and ask Claude to copy the file over. In the Python SDK, with `response` as the earlier response:

```python
followup = client.messages.create(
    model="claude-opus-5-6",
    max_tokens=4096,
    container=response.container.id,
    messages=[
        {
            "role": "user",
            "content": "Copy /tmp/results.xlsx into $OUTPUT_DIR and list that directory in the same command.",
        }
    ],
    tools=[{"type": "code_execution_20250825", "name": "code_execution"}],
)
```

The file's `file_id` then appears in the new result. This works only before the container expires; a request that references an expired container returns an error.